So that a plant has a single page for its morning numbers, each site gets exactly one dashboard: the first run builds it, and subsequent runs refresh that same page. Two timestamps appear at the top, in the form "Updated [timestamp] · data as of [timestamp]", above a Today panel and a Trend panel. The Claude for Manufacturing plugin's `morning-plant-pulse` skill titles this page "<Site>: Operations Command Center".